**Where does the timeout go: worker, agent, or MCP client?**

*I want slow MCP calls cut off. Which layer do I configure?*

Configure the MCP client. In Claude Managed Agents (beta), a self-hosted sandbox worker that wraps an MCP server as custom tools keeps one MCP session open for its whole life. A timeout there turns a hung tool call into an error result instead of a stalled call, so the failure is faster and clearer. In Python (`mcp` 1.24 or later):

```python
from datetime import timedelta
from mcp import ClientSession
from mcp.client.streamable_http import streamable_http_client

async with (
    streamable_http_client("http://mcp.internal.example.com:8000/mcp") as (read, write, _),
    ClientSession(
        read, write, read_timeout_seconds=timedelta(seconds=60)
    ) as mcp_session,
):
    await mcp_session.initialize()
```

Note that the value passed here is a `timedelta`, set to 60 seconds.